**Q: I'm writing a billing estimator for Claude prompt caching. Can I hardcode one multiplier for cache hits?**

No, you need a per-model lookup. Cache hits and refreshes (tokens read from an existing cache entry) are priced as a fraction of base input, and that fraction falls into three groups:

- **0.025x:** Claude Fable 5.2, Claude Mythos 5.2, Claude Fable 5.1 and Claude Mythos 5.1
- **0.05x:** Claude Opus 5.6, Claude Opus 5.5, Claude Sonnet 5.6 and Claude Sonnet 5.5
- **0.1x:** the standard rate for all other models

Version numbers matter within a family. Claude Opus 5.5 reads at 0.05x, for instance, while Claude Opus 5 stays at the standard 0.1x.